**Q: One of my reports keeps leaving docs half finished and I want to write "careless." What would Anthropic's HR plugin advise?**

A: Describe what the person did rather than what kind of person they are. The `performance-review` skill in the human-resources plugin of anthropics/knowledge-work-plugins lists this among its tips: "Focus on behaviors, not personality". Its example matches your case closely, since it contrasts "Your documentation has been incomplete" with "You're careless." The first sentence reports an observable behavior, and the second labels the employee's character. Turning vague feedback into specific behavioral examples is also one of the skill's stated uses, so you can run `/performance-review` for help with the rewording.